`baseUrl(Optional<String>)` is removed from the `HttpRequest` builder in the Claude API Java SDK release that uses API version `2026-10-21`. The overload that remains, `baseUrl(String)`, no longer accepts `null`. On the built request, the getter `baseUrl()` returns a `String` as it did in v2, with the difference that the value is never `null`.

```java
HttpRequest request = HttpRequest.builder()
    .method(HttpMethod.GET)
    .baseUrl("https://api.anthropic.com")
    .build();

String baseUrl = request.baseUrl(); // never null
```